Publishing someone else's private information without explicit permission is ruled out for participants in the anthropics/anthropic-sdk-rust project on GitHub. So are trolling, insulting or derogatory comments, personal or political attacks, public or private harassment, and any form of harassment, intimidation or discrimination. A catch-all clause adds "Other conduct that could reasonably be considered inappropriate in a professional setting." These prohibitions form the "Unacceptable behavior" list of the Anthropic SDK for Rust Code of Conduct.